**A 400 error from sampling fields after changing API version**

Code that moves from Claude API version `2023-06-01` to `2026-10-21` will get a 400 error if its requests still carry a sampling setting. Choosing another model doesn't help, because the newer version rejects these fields on every model, and choosing another value doesn't help either. The fields to remove are `temperature`, `top_p` and `top_k`; a request on `2026-10-21` must leave out all three.